The agent lifecycle in Claude Managed Agents includes four named operations: create, update, list-versions and archive. Create brings a new agent into existence, and update changes one that already exists. List-versions returns the versions of an agent, and archive is the operation for retiring it. These operations belong to agent setup and act on the agent itself, which is a separate piece of the product from the session.